**Q: My TypeScript Agent SDK app fires prompts from its own nightly scheduler. Nobody is typing. How do I make that clear to Claude?**

Declare each run as a scheduled run, so that Claude Code frames the turn to the model as a scheduled task rather than as live input from the user. This needs TypeScript Agent SDK v0.3.280 or later and takes two steps.

First, start the session with `CLAUDE_CODE_HOST_SCHEDULED_RUN` set to `1` in the `env` option. Second, send the run's `SDKUserMessage` with this origin, and without `isSynthetic`:

```typescript
origin: {
  kind: "task-notification",
  subkind: "scheduled-trigger",
  fireReason: "scheduled"
}
```

Claude Code ignores the declaration in a process started without that variable, or in one whose environment carries `CLAUDECODE` or `CLAUDE_CODE_CHILD_SESSION`.